**I'm writing a switch statement over organization roles for the Claude API, and I've got admin, developer, billing and user. That's all of them, right?**

No, that list covers only four of nine. The `OrganizationRole` type in the Claude API's Organization reference accepts these string values:

- `"admin"`
- `"billing"`
- `"claude_code_user"`
- `"developer"`
- `"managed"`
- `"membership_admin"`
- `"owner"`
- `"primary_owner"`
- `"user"`

Your switch is missing `"claude_code_user"`, `"managed"`, `"membership_admin"`, `"owner"` and `"primary_owner"`. Note that `"owner"` and `"primary_owner"` are two distinct values, as are `"admin"` and `"membership_admin"`, so each one needs its own case.